**Where do I find the ID that Terraform wants for an existing Anthropic object?**

*Half of our Anthropic setup predates our Terraform repo. Can I adopt those objects, and how do I know what identifier to give Terraform?*

Yes, you can adopt them. The Anthropic Terraform provider can import every resource listed on the "How the Terraform provider behaves" page. Each resource has a reference page on the Terraform Registry under `anthropics/anthropic`, and that page shows its import ID.

Declare the adoption with an `import` block. `to` is the address the resource will have in your configuration, and `id` is the existing object's import ID:

```hcl
import {
  to = anthropic_workspace.research
  id = "wrkspc_01AbCdEf23GhIj"
}
```

After adding the block, generate the matching resource block with `terraform plan -generate-config-out=generated.tf`.